**Forwardable links as a threat to Sign in with Claude**

Several rules for Sign in with Claude (a beta service) answer the same attack: one person prepares a link, and another person opens it.

The clearest case is an installed desktop, CLI or mobile app that polls your back end for the sign-in's result. An attacker starts a sign-in in their own copy and sends the authorization link to a victim. The victim approves, `state` matches because it reveals nothing about who approved, and the attacker's app is signed in as the victim. The remedy is to keep the flow on the originating device. The app generates `state`, `nonce` and the code verifier, opens the authorization URL in a browser, receives the callback itself, and verifies `state` and `iss` there.

Some surfaces can't meet that condition. A chatbot's callback has no path to the device that began the sign-in, so a chatbot shouldn't start one. Moving the button to a web page doesn't help if the page recognizes the chatbot's or app's user by something a person can pass along, like a token in the URL or a code issued by the chatbot or app.

Links can also work in the opposite direction. An emailed sign-in link may log a victim's browser in to the wrong account, and adding Claude there would send their later sign-ins to it. So the form that adds Claude shows the account's verified email address and can't be framed by other sites. It also carries the account's ID, which the server accepts only if it equals the account in this browser's session. The server stores the session's account ID with `state`, `nonce` and the code verifier, then deletes all four after linking or showing an error, which prevents reuse.